**Decision guide: placing a problem report or billing question**

This guide follows the `/kb-article` skill, part of the customer-support plugin in Anthropic's knowledge-work-plugins GitHub repository, which has Claude draft knowledge base articles.

**Which top-level category fits?** The skill tells Claude to use a hierarchy that matches how customers think. It suggests five top-level categories: Getting Started, Features & How-tos, Integrations, Troubleshooting, and Billing & Account.

**Is something going wrong for the customer?** Look under Troubleshooting, which has three subcategories: Common errors, Performance issues and Known issues.

**Is it about plans, charges or the account?** Look under Billing & Account, where the choices are Plans and pricing, Billing questions and Account management. Account setup is the exception, since it sits under Getting Started.

**Does the draft cover more than one problem?** Each article should stay focused on one problem and one solution. A draft that is growing too long should be split, and each resulting article can then be filed separately.

**Is it an FAQ?** An FAQ is a quick answer to a common question. The skill advises linking it to a detailed article with wording such as "For a full walkthrough, see [Guide to X]".

**Is it a known issue?** A known issue article documents a known bug or limitation. It should link to the workaround, and the chain from the problem to the solution should be kept short.